Priya has just taken over the books at a furniture importer, and the last three days of every month bury her in hand-typed ledger postings. She wants guidance on which account to debit, which to credit and what paperwork to attach. The journal-entry-prep skill covers that work. It belongs to the Finance & Accounting plugin in Anthropic's GitHub repository anthropics/knowledge-work-plugins, and its purpose is to help prepare journal entries with proper debits, credits and supporting documentation for month-end close. It is meant for booking accruals, prepaid amortization, fixed asset depreciation, payroll entries, revenue recognition or any manual journal entry. Its front matter marks it `user-invocable: false`. Priya can install the plugin that contains it with two commands:

```bash
claude plugin marketplace add anthropics/knowledge-work-plugins
claude plugin install finance@knowledge-work-plugins
```

The skill does not provide financial advice, and it says qualified financial professionals should review all entries before posting.